A solutions architect is planning a client's rollout on Faraday, the customer context platform, and wants an inventory of what Claude can build there. The Faraday connector for Claude lists these create tools:

```
create_account
create_attribute
create_cohort
create_connection
create_dataset
create_market_opportunity_analysis
create_outcome
create_persona_set
create_place
create_recommender
create_scope
create_stream
create_target
create_trait
create_upload
create_use_case
create_webhook_endpoint
```

Many match the stages of Faraday work. Connections, Datasets, Traits and Streams bring data in. Cohorts define populations. Outcomes (propensity models), Persona Sets and Recommenders model behavior. Scopes and Targets deliver per-person fields and predictions. Tools named `create_*` are write tools in this connector, so each one changes the Faraday account that the architect has authenticated as.